Reviewing a trace, Kofi sees `anthropic.messages.create` twice, one nested under the other, and worries that his code sent the request two times. It sent one. In OpenTelemetry tracing of Claude requests (beta), the span kind tells the two apart. The outer span has kind CLIENT and comes from the `anthropic` SDK in his process, because it is the SDK's view of an outbound request. The inner span has the same name with kind SERVER. The Claude API emits it for that same request, and it sits directly under the CLIENT span once it reaches his backend.

The SERVER span never passes through his process. It is delivered to a destination registered in the Console and exists on the Claude API only, while SDK spans also work on Amazon Bedrock, Google Vertex AI and Microsoft Foundry.